**Q: Quick rundown of Claude Sonnet 4.6? Release date, what it's for, whether it does thinking.**

Claude Sonnet 4.6 launched on February 17, 2026. Anthropic introduced it as its latest balanced model at the time, combining speed and intelligence for everyday tasks. It does think: Claude Sonnet 4.6 supported extended thinking from launch. The improvement called out in the announcement was agentic search, meaning search that the model carries out while working as an agent, where Claude Sonnet 4.6 delivered better performance while consuming fewer tokens. It also supported a 1M token context window, which was in beta at launch and left beta for this model on March 13, 2026.